Pattern 1 of "Retrieve Meeting Details and Subscribe to Events", a guide in the Zoom plugin for Claude (`partner-built/zoom-plugin` in the anthropics/knowledge-work-plugins repository), is called REST API + Webhooks. Its implementation is a Node.js server built on Express, with `axios` for outbound HTTP calls and `crypto` for hashing. The server listens on port 3000 and has two routes: `GET /api/meetings/:meetingId` fetches a meeting and starts tracking it, while `POST /webhooks/zoom` receives the events that Zoom sends.

```javascript
const express = require('express');
const axios = require('axios');
const crypto = require('crypto');

const app = express();
app.use(express.json());
```